Students using a geometry homework helper get careful proofs from Claude Fable 5.1, and short clarifying questions go to an older Claude model. The developer sees `model_binding_mismatch` entries on the older model's turns and starts rewriting the stored chat to make them disappear.

Rewriting is the wrong response. Each `thinking` block's `signature` records the model that produced it, and the Claude API drops a block that the current model cannot read. The `model_binding_mismatch` entries mark those drops. This is reasoning lost by routing, which is separate from a prefix break, where content before a block was changed.

The remedy is a routing choice: keep the conversation on the model that produced the reasoning, or accept that the older model's turns run without it. Report the affected conversations and turns beside the prefix breaks so that the product owner can decide.